Jamal's consultancy sends its Claude Code requests through its own server rather than straight to Anthropic. After an update, he found that he could no longer use Remote Control, while a friend at another firm still could.

The cause is his `ANTHROPIC_BASE_URL` setting. Claude Code 2.1.196 disabled Remote Control whenever that environment variable points at a non-Anthropic host, and the consultancy's server is such a host. The change brought this case in line with existing behavior: Remote Control was already disabled under `CLAUDE_CODE_USE_BEDROCK`, `CLAUDE_CODE_USE_VERTEX` and `CLAUDE_CODE_USE_FOUNDRY`.

To diagnose a missing Remote Control on 2.1.196 or later, Jamal can check four variables. If `ANTHROPIC_BASE_URL` names a host that is not Anthropic's, or if Claude Code is running under any of the three provider variables, Remote Control being disabled is the expected behavior.